The CoinGecko connector for Claude, a marketplace listing on claude.com for live crypto market data, provides twelve tools:

```
compare-coins
get-categories
get-coin-history
get-coin-info
get-coin-market-chart
get-coin-markets
get-crypto-news
get-global-market
get-top-gainers-losers
get-trending
search-coingecko
send_feedback
```

Nine of the names begin with `get-`. The remaining three are `compare-coins`, `search-coingecko` and `send_feedback`, and the last of these is the only one written with an underscore instead of a hyphen.